**Quick one: I wrote an MCP server for our inventory database, and it's reachable only from the office network. What's the Claude Platform feature for that called, and is it generally available?**

The feature is MCP tunnels. It lets you connect to MCP servers that sit in your private network, which matches an inventory server reachable only internally.

On maturity, it wasn't announced as generally available. MCP tunnels became available on May 19, 2026 as a research preview, so factor that status into how heavily you depend on it. When you search for setup instructions, use the exact term "MCP tunnels".